The single-artifact structure in the algorithmic-art skill (anthropics/skills repository) is an HTML skeleton that loads p5.js version 1.7.0 from cdnjs, keeps styling in an inline `<style>` block, places a `canvas-container` div and a `controls` div in the body, and puts all p5.js code in an inline `<script>`: parameter objects, classes, functions, `setup()`, `draw()` and UI handlers.

```html
<!DOCTYPE html>
<html>
<head>
  <!-- p5.js from CDN - always available -->
  <script src="https://cdnjs.cloudflare.com/ajax/libs/p5.js/1.7.0/p5.min.js"></script>
  <style>
    /* All styling inline - clean, minimal */
    /* Canvas on top, controls below */
  </style>
</head>
<body>
  <div id="canvas-container"></div>
  <div id="controls">
    <!-- All parameter controls -->
  </div>
  <script>
    // ALL p5.js code inline here
    // Parameter objects, classes, functions
    // setup() and draw()
    // UI handlers
    // Everything self-contained
  </script>
</body>
</html>
```